**I keep seeing "GTM AI" mentioned with the ZoomInfo plugin for Claude. What is it, and how much data is behind it?**

GTM stands for go-to-market. The ZoomInfo plugin's listing in the Claude marketplace describes GTM AI as "the agent-native interface to ZoomInfo." According to that listing, it connects Claude to "verified intelligence on 100M+ companies and 600M+ contacts," so that a user can run go-to-market work from a single prompt. Both figures, and the description of the data as verified, are the listing's own claims. One sample prompt from the listing shows the scale of a single request: "Research Acme Corp and map the buying committee for a security deal."